`getUserMeetingReport(userId, from, to)` reports one user's Zoom meeting usage over a date range in the partner-built Zoom plugin's "Minutes Calculation for Billing" guide. It calls `GET https://api.zoom.us/v2/report/users/{userId}/meetings` with `from`, `to` and `page_size: 300`. The `duration` of each returned meeting is summed into `totalHostMinutes`, and the number of meetings is given as `totalMeetings`.

```javascript
const response = await axios.get(
  `https://api.zoom.us/v2/report/users/${userId}/meetings`,
  {
    params: { from, to, page_size: 300 },
    headers: { 'Authorization': `Bearer ${accessToken}` }
  }
);
```